The **Active** label under **Storage destinations** in the Claude Console says that at least one workspace is set to use your bucket for Enterprise Frontier Safeguards (EFS) customer-owned storage, a beta feature. It can appear while no objects have arrived yet, so it is not evidence that data is being stored. For that evidence, list the bucket's `slab/` folder, where objects show that Sealed Safety Data arrives.